Rosa, a customer success lead, has just linked Slack and her email to Claude. She hesitates over the message box, assuming there is a special syntax or command for telling Claude which app to search.

Plain wording is enough. In Claude Cowork, those links are connectors, and once a connector is on, a user refers to it naturally in the prompt. Rosa can write:

```
Check what the team said in Slack about the launch
```

or:

```
find the customer follow-up email from last quarter
```

Claude knows where to look in both cases, even though the second prompt names no app. The condition is that the connector is switched on for the task, which Rosa can check in the + menu of the message box, where connectors are toggled on and off.